A marketing-copy tool renews customer tokens in a worker that can be killed during deploys. If the worker dies just after sending a renewal, the restarted one would read the old token and send it again.

In Linked billing (Claude Platform OAuth beta), where each customer's OAuth token bills only that customer, a replaced refresh token that arrives after 30 seconds ends the connection. Anthropic's Python refresh sample guards against this by saving a hold, a flag meaning that the token might have been used, before anything is sent:

```python
tokens = load_tokens(connection_id)
if tokens.on_hold:
    raise hold_error(connection_id, f"Reason: {tokens.hold_reason}.")
...
held = replace(tokens, on_hold=True, hold_reason="lost")
save_tokens(connection_id, held)
```

`load_tokens` and `save_tokens` use your secret store, and `hold_error` builds a `RefreshOnHoldError`. After a crash the hold remains stored. Every later `refresh_connection()` call raises that error without sending the token, even with `force=True`, because the hold check comes first.